Before committing to an architecture, the developer of a macOS 27 research notebook writes a wish list: tune how repeated prompts are reused, cut output at a marker, process notes in bulk, upload documents once, measure prompt size, and switch on experimental API features.

Claude for Foundation Models, the beta Swift package that connects Claude to Apple's Foundation Models framework, offers none of those six. The features unavailable through it include:

- prompt caching controls (caching itself is applied automatically)
- stop sequences
- batch processing
- the Files API
- token counting
- beta headers

Apple's provider protocol has no representation for them, and the package surfaces only what that protocol can express. The notebook can still use the package for its interactive `LanguageModelSession` work, including streaming, structured output and tools. Direct Messages API access in another language comes from the Client SDKs.